**Sorting a change request by whether the session can still accept it**

When a request arrives to alter a session that Claude Managed Agents (beta) has already created, ask which part of the agent it touches. Swapping skills, rewriting the system value, choosing another model, or moving the `inference_geo` pin is not possible on that session, because those were settled when it was created. Giving the agent different tools or different MCP servers is possible, since those live in `tools` and `mcp_servers`, the two fields that remain open to change. Even then, wait until the session reports `idle` with no workflow run left open.